# Troubleshooting: the Inference hooks endpoint is missing requests

**Symptom.** An organization's Inference hooks endpoint, the address that receives prompts and returns verdicts, sees less traffic than expected or none.

**Where to look.** Query the Compliance API for configuration changes:

```
GET /v1/compliance/activities?activity_types[]=inference_hooks_config_updated
```

**Check 1: `rollout_percentage`.** This number, from 0 to 100, is the share of requests and uploads inspected after the change, and 0 disables inspection. A null tells you only that this update did not change the percentage, so look at earlier activities for the value in force.

**Check 2: `validate_prompts`.** If it is false, prompts and tool calls are both withheld from the endpoint. A null or missing value needs context. On a save, it appears when the save left the setting out, prompt validation is on, and the setting is unavailable to the organization. On the record written when Inference hooks was turned on, which sets `enabled` to false, it appears unless prompt validation was off or file validation was on.

**Check 3: `rbac_inclusion_enabled`.** When true, hooks apply only to members whose role grants the Inference hooks inspection permission. Three kinds of traffic are then not sent: requests from members lacking the permission, requests tied to no member (such as those made with an API key), and requests from Claude in Slack conversations. Null means off, either because nothing was saved or because the setting is unavailable.

**Check 4: the members' roles.** The permission comes only from a custom role to which it was added. Setting "Capability access" to "All capabilities" or "All generally available" does not include it. Members on built-in roles such as User, Admin or Owner never hold it, so an Owner's test prompt will not reach the endpoint while `rbac_inclusion_enabled` is on.